Two days before a release, a team lead must choose between two libraries that do the same job. He wants numbers he can compare and show his team, and he wants them before either library ends up in the live product.

Socket, a dependency-scanning plugin in the Claude marketplace, is described as producing this kind of result. Its listing says that with a single command, Claude will return detailed security scores on a scale of 0–100 across five critical dimensions. The stated purpose is to help users make informed decisions and avoid risky dependencies, meaning outside packages a project relies on, before they hit production. By the listing's account, the lead gets scores broken out by dimension on a common 0–100 scale, which gives him figures to set side by side when weighing the two candidates.